A podcast-editing service has a lead agent that learns, early in the conversation, that the host wants every sponsor mention removed. When the lead agent hands the transcript cleanup to a helper, the sponsor mentions come back untouched, and the developer wonders why the helper ignored the instruction.

The helper never saw it. In a Claude Managed Agents multiagent session (beta), the coordinator and each subagent run in separate threads, each with its own conversation history and its own tools from that agent's config. What the threads share is the container and filesystem.

The instruction therefore has to travel explicitly, in one of two ways. The coordinator can state the sponsor rule in the message it delegates, or it can write the rule to disk, where the subagent can read it. The same caution covers tools: a tool configured on the coordinator is not available to a subagent just because they share a session.